**Hi, I'm fairly new to the Claude API. Is there any way to see where in the world my request was actually processed?**

Yes. A response from the beta Messages API (`POST /v1/messages`) has a `usage` object, which holds billing and rate-limit information, and one of its fields is `inference_geo`. That field gives the geographic region in which inference ran for that particular request.

The value is either a string or null, so handle the null case when you log or display it. Note that it is not a top-level field of the message: you read it as `usage.inference_geo`, next to fields like `input_tokens`, `output_tokens` and `service_tier`.